**Q: Planning to use `code_execution` and `web_fetch` with Claude. Can I assume there's never anything for my side to deal with?**

Usually, but not in every case. Both are server tools in the Claude API, meaning they run on Anthropic's infrastructure. `web_search` and `tool_search` belong to the same category. Normally the results reach you directly, and your application doesn't handle execution.

The exception involves client tools, which are the tools your own application runs. Claude can call several tools at once, a behavior known as parallel tool use. If it calls a server tool in the same group of parallel calls as one of your client tools, you can't count on seeing the server tool's results directly. Plan for that case whenever a request offers both kinds of tools.